The Fastmail MCP server in the Claude marketplace provides 24 tools. They cover email, calendars, contacts and notes, among other things, with names such as `search_email`, `create_event`, `search_contacts` and `read_note`. The server is intended for Fastmail customers and accounts, and MCP is the open standard for how AI clients talk to external data and tools.